"Cheaper, but not noticeably worse" is the only instruction a developer got for her laundry-pickup service's chat agent. She needs numbers that decide what counts as noticeable before any experiment begins.

The Claude API skill's `hillclimb` command, a configuration search over an evaluation set, judged changes against explicit gates in Anthropic's September 6, 2026 runs on tau2-bench retail, scored on 57 held-out tasks:

- The first search started from Claude Opus 5 at 76.0% and set a pass-rate floor 2 points lower, at 74.0%, rounded up to 43 of 57 tasks (75.4%) for its verdicts.
- It never ran one prompt edit, because the predicted gain of 0.5 tasks fell under its 2-task adoption gate.
- The second search, starting from Claude Sonnet 5, used a floor of 45 of 57 (78.9%) and a 15% cost gate.

She can likewise fix a floor in whole tasks, a minimum gain and a minimum saving.